The `limit` query parameter of the Claude API's beta List Workspace Rate Limits endpoint (`GET /v1/organizations/workspaces/{workspace_id}/rate_limits`) is an optional number that caps how many items a page holds. Its minimum is `1` and its maximum is `1000`. Leaving `limit` out does not select a default page size: the endpoint returns every matching entry in one page, and the `next_page` cursor in the response is `null`.